**The exact command to unpack and seed a new Compose release**

*Question:* Can someone give me the copy-paste for preparing the new release of self-hosted Claude Managed Agents on Docker Compose, and say what the placeholders mean?

*Answer:* Leave the old stack running and change to its Compose directory, the one containing its `docker-compose.yml`. Then run:

```bash
releases="<directory>"
tar -xzf "$releases/<archive>.tar.gz" -C "$releases" &&
sh "$releases/<archive>/compose/keep-names.sh" && cp .env compose.config.yaml "$releases/<archive>/compose/"
```

`<directory>` is the full path of the permanent directory where you put the new archive. `<archive>` is the archive's file name with `.tar.gz` left off. Should any of the commands fail, fix that error first, and edit the new files only afterward.